`AnthropicClient client = new();` constructs the client used for the Claude Message Batches API in the Anthropic C# SDK. It follows three SDK imports: `Anthropic`, `Anthropic.Models.Messages` and the batch-specific `Anthropic.Models.Messages.Batches`. Anthropic's batch example adds three .NET namespaces as well, namely `System`, `System.Linq` and `System.Threading.Tasks`. Calls on `client.Messages.Batches` come after this preamble.

```csharp
using System;
using System.Linq;
using System.Threading.Tasks;
using Anthropic;
using Anthropic.Models.Messages;
using Anthropic.Models.Messages.Batches;

AnthropicClient client = new();
```